**Finding the best quality-per-dollar and quality-per-second configuration**

To learn which setup gives the most quality per dollar and per second, one of Anthropic's Code with Claude workshops runs an LLM eval suite across several models and inference parameters, namely extended thinking and effort. A Claude Code skill performs the sweep and also audits the eval suite itself. This workshop is titled "Picking the Right Model", and its materials are in the `rightmodel/` directory of `anthropics/cwc-workshops` on GitHub.